Two bulk runs of the same fitness-coaching conversations on `claude-opus-5-6` ended differently. Monday's run finished cleanly, while Tuesday's had dozens of failed items, though both used histories whose workout notes had been edited. The only difference was one option a teammate added on Tuesday.

That option was `prefix_mismatch_behavior`, which decides how a Message Batches item treats a thinking block that fails the prefix check. The check fails when something before the block changed after Claude produced it. An item that sets `params.thinking.block_binding.prefix_mismatch_behavior` to `"error"` resolves as `errored` in that case, which explains Tuesday. An item that leaves the setting unset never gets the 400 error "The block is bound to a different conversation", which explains Monday: the API drops the invalid blocks or, on some models, can let them through. The setting is used with the beta header `anthropic-beta: thinking-binding-controls-2026-08-01`.